Zanele builds a writing assistant for a publishing house. Her wish list has four items: packaged know-how for the agent, less glue code around her MCP (Model Context Protocol) setup, notes that the agent keeps on disk, and a non-beta way to choose how thinking is shown.

Each item matches an addition to the Anthropic TypeScript SDK (anthropic-sdk-typescript):

- Agent skills were added in version 0.67.0 (2025-10-16).
- MCP SDK helper functions were added in version 0.72.0 (2026-01-29).
- Filesystem memory tools were added in version 0.79.0 (2026-03-16).
- The thinking display setting became generally available in that same version, 0.79.0.

Her repository is on 0.72.0, which covers agent skills and the MCP helpers. The last two items require her to move to 0.79.0 or later.